An agent harness is the software that runs Claude in a loop on a task. Some harnesses compact context or let Claude save context to external files, as Claude Code does. When yours does, consider saying so in the prompt. Without that information, current models (Claude 4.6 and later, and Claude Haiku 4.5) might sometimes try to bring their work to a close as the context limit nears. The memory tool is a good companion to context awareness, the remaining-space tracking found only in Claude Haiku 4.5 and Claude Sonnet 4.5, for managing transitions between windows.